Four platforms give stable access to folders of instructions, scripts, and resources that extend Claude. Three are the Claude API, Claude Platform on AWS, and Claude Models on Google Cloud (Anthropic managed). The fourth, Microsoft Foundry, restricts access to Hosted on Anthropic deployments and has no support for the endpoint that downloads a skill version. A developer authenticates with Claude API credentials or with credentials for a cloud platform offering the feature, which is named Agent Skills.